Elif's team built an in-house tool server for its issue tracker and named it after the tracker. Their organization also has a claude.ai connector with that same name. In sessions started interactively, the in-house tools are missing, although the server's configuration is valid.

This is a name collision. In a Claude Code self-hosted environment, the public beta on Team and Enterprise plans where your own runner executes cloud sessions, Anthropic's control plane can deliver claude.ai connectors to a session as MCP servers. When a session received a connector, a server of the same name from the host's `.claude.json` or a repository's `.mcp.json` isn't connected.

To use both, Elif gives her server a different name. If it's defined in the repository, she renames the entry in `.mcp.json` and commits it. If it's in the host's `.claude.json`, she renames it there and restarts the runner, which reads host config once at startup.